The prefix `=?base64?` in MCP's SEP-2243 (Streamable HTTP header standardization, created 2026-02-04) tells a server that a header value is Base64-encoded, and it is recognized only in lowercase. The conformance tests include this input:

```
=?BASE64?SGVsbG8=?=
```

Because the prefix is not lowercase, the server treats the whole value as a literal string rather than as Base64. This differs from header names such as `Mcp-Method`, which are case-insensitive.